**What role does the Slack plugin claim Slack plays for agents?**

The Slack plugin's listing in the claude.com marketplace casts Slack as the place where an agent's findings reach the team. In its words, the plugin transforms Slack into "the interactive layer where agent insights become team-visible work." The listing credits this to one thing: the plugin embeds Slack-native search and messaging intelligence. The claim, then, has two parts. The means is search and messaging intelligence native to Slack, and the stated result is that agent insights turn into work a team can see. This is the listing's own description of the plugin, which connects Claude Cowork to a Slack workspace.